The `model_map` key under `inference.gateway` translates model IDs on a self-hosted Claude Managed Agents server that has `inference.provider: gateway`. Each key of the map is a model ID that agents can name, and each value is the ID that the model gateway expects. The map is required and has no default. It lives only in the server's YAML settings file, with no environment variable. Quote every value, following the same rule as `inference.headers`.

```yaml
inference:
  gateway:
    model_map:
      <id-that-agents-name>: "<id-that-the-gateway-expects>"
```